A recipe site feeds scraped cookbook chapters to Claude on the Claude API. To learn how big a chapter is, the developer creates a real message and reads the `usage` object afterwards, which spends a message request on every measurement.

Token counting does this ahead of time. Its endpoint, `/v1/messages/count_tokens`, accepts the same structured inputs as message creation and returns estimated input tokens. It is free to use, with rate limits separate from message creation. The Python SDK exposes it like this:

```python
import anthropic

client = anthropic.Anthropic()

response = client.messages.count_tokens(
    model="claude-opus-5-6",
    messages=[{"role": "user", "content": "Extract the recipes from this chapter: ..."}],
)

print(response.json())
```

That same path is the endpoint to which token counting's data handling status applies: eligible for zero data retention, with restrictions for Covered Models, and eligible for HIPAA readiness.